One search result looks promising to a real estate lawyer, but a two-line description tells him little about what the skill would actually instruct Claude to do. The registry-browser skill of the Legal Builder Hub plugin, in Anthropic's claude-for-legal repository, has a preview step for this moment. Every match comes with the option [View full SKILL.md], where SKILL.md is the file that defines the skill.

When he chooses "view full SKILL.md", the registry-browser skill tells Claude to fetch the file and show all of it. The point is that the user reads the file before deciding to install, and the skill sums up its aim as "No surprises." He reads the complete text and then decides whether to install.